**PowerShell status line script for Claude Desktop on 3P: input, color, output**

A PowerShell (`.ps1`) status line script for Claude Desktop on third-party (3P) on Windows reads one line of JSON session data with `[Console]::In.ReadLine()` and parses it with `ConvertFrom-Json`, which exposes fields such as `$session.model.display_name`. It builds ANSI color codes from the escape character, `[char]27`: `[33m` gives yellow and `[0m` resets to gray. `Write-Output` prints the line that appears above the message box.

```powershell
[Console]::OutputEncoding = New-Object Text.UTF8Encoding $false
$line = [Console]::In.ReadLine()
$session = $line | ConvertFrom-Json
$esc = [char]27
$yellow = $esc + '[33m'
$reset = $esc + '[0m'
Write-Output ($yellow + '82%' + $reset + ' of $500 used this month')
```